A marina's harbour-office agent has to read berth assignments and also change them, and the developer is unsure how to express two permissions without handing the agent a token.

Self-hosted Claude Managed Agents covers this with workload authorization grants (beta), where the server gets an OAuth access token for the agent. The developer adds a vault credential whose `auth` object has the type `wag`, names the MCP server's URL and carries a `scope`. That scope is one space-separated list:

```json
{
  "type": "wag",
  "mcp_server_url": "https://mcp.example.com/berths",
  "scope": "berths:read berths:write"
}
```

Leaving `scope` out is possible, and the authorization server's rules then set the access. Keycloak is the exception: if the marina uses that open-source server as its authorization server, the credential should always set a scope.